**The OAuth `resource` parameter in Claude connectors that use Microsoft Entra ID**

The `resource` parameter names the server that an access token is for. When Claude connects to an MCP server as a connector, it sets `resource` to the full MCP server URL, path included. Microsoft Entra ID issues a token when that same value is listed under **Expose an API > Application ID URI**, which is `identifierUris` in the manifest, on the app registration representing the protected API. Having only the default `api://{client-id}` URI there isn't sufficient.